The operations lead at a toy retailer has just approved a holiday promotion that her assistant drafted, and she asks where it went and when customers will see it. For the merchant agent in Anthropic's commerce-agents repository, the marketing-campaigns skill covers this moment. Campaign drafts, copy changes and budget moves are staged, meaning held until a person approves them. After an apply, when the staged change has been put through, the skill tells Claude to say where the send now sits in the host's campaign system, the campaign tool of the business that deploys the agent.

The send date and the spend are that system's to carry out, because scheduling, sending and spending happen there. The operations lead should be told the promotion's place in that system, which then handles delivery and spending.